Capability-first model selection on Claude Platform begins with Claude Opus 5.6 and optimizes for efficiency later. It is best for these kinds of work:

* Complex reasoning tasks
* Scientific or mathematical applications
* Tasks requiring nuanced understanding
* Applications where accuracy outweighs cost considerations
* Advanced coding and high-autonomy agentic work